Before shipping a fixed plugin version through the Claude Plugins API, check the plugin's owner and marketplace type. When a member owns the plugin, the API offers no upload path, so the change must come from that member working in claude.ai. When the organization owns it, the Create a version upload works, with one risk: an unpinned plugin, meaning one not fixed to a chosen served version, may become unavailable to members. Both rules describe plugins in a marketplace of type `manual`.